**Q: I assumed the RAG walkthrough in "Claude with Amazon Bedrock" would make me sign up for a hosted vector database. Which one does it use?**

It doesn't use a hosted one. The RAG (Retrieval-Augmented Generation) walkthrough in that Claude Academy course builds its vector database from scratch with a custom Python class called `VectorIndex`. The class has two jobs: storing embeddings (numerical vectors that represent text) and performing similarity searches over them. You store with `add_vector` and query with `search`:

```python
store = VectorIndex()

for embedding, chunk in zip(embeddings, chunks):
    store.add_vector(embedding, {"content": chunk})

results = store.search(user_embedding, 2)
```

Here `chunks` holds the pieces of the document, `embeddings` holds their vectors, and `user_embedding` is the vector for the user's question.